A vendor of warehouse inventory software deploys its Claude assistant on whichever cloud each customer prefers. The team wants the same "working on" line in every deployment and needs to know where that is possible.

Thinking titles, short status lines streamed while Claude thinks, are in beta on the Claude API, Amazon Bedrock, Claude Platform on AWS, Claude Models on Google Cloud (both Anthropic managed and Google managed), and Microsoft Foundry. Each deployment streams a Messages API request, sets `thinking.display` to `"titles"`, and sends the `thinking-display-titles-2026-12-01` beta header.

One endpoint needs a fallback. On Amazon Bedrock's `bedrock-runtime` endpoint, Claude 4.6 and earlier models might reject the header with a 400 error. That covers Claude Opus 4.6, Claude Opus 4.5, Claude Sonnet 4.6 and Claude Haiku 4.5. If it happens, the deployment should omit the header and use another display value.